In Anthropic's car insurance support example, Claude welcomes customers and gives general company information; explains electric vehicle coverage and answers related questions; keeps the discussion on car insurance while redirecting unrelated questions; and collects details, submits them to a quote generation API, and shows the result. Those groups of behavior correspond, in order, to the chatbot's four key tasks: greeting and general guidance, product information, conversation management, and quote generation.